A 403 from the Claude API after a successful Workload Identity Federation (WIF) exchange is a matter of scope. Anthropic accepted the identity provider's JWT and issued a token, but that token's scope does not cover the requested endpoint. Because the matched federation rule grants the scope, the place to look is the rule's `oauth_scope`.